Renaming a Claude Managed Agents session on Amazon Bedrock from the command line takes a JSON body with the new `title`, posted to the regional host `bedrock.$AWS_REGION.amazonaws.com`. AWS credentials authenticate the call: curl's `--aws-sigv4` option signs it for the `bedrock` service, `--user` supplies the key ID and secret, and a header carries the session token.

```bash
curl https://bedrock.$AWS_REGION.amazonaws.com/anthropic/v1/sessions/$SESSION_ID \
    -H 'Content-Type: application/json' \
    -H 'anthropic-version: 2026-10-21' \
    -H 'anthropic-beta: managed-agents-2026-04-01' \
    --aws-sigv4 "aws:amz:$AWS_REGION:bedrock" \
    --user "$AWS_ACCESS_KEY_ID:$AWS_SECRET_ACCESS_KEY" \
    -H "x-amz-security-token: $AWS_SESSION_TOKEN" \
    -d '{"title": "Claim 2291"}'
```

The operation invoked here is the beta Update Session endpoint.